**Questions and answers: timing-based evidence for agentic coding**

These answers draw on Anthropic's guide "How to scale agentic coding across your engineering organization," which discusses how teams measure the impact of tools like Claude Code.

*Which indicators do teams follow besides lines of code?*

Anthropic lists six: cross-functional efficiency, onboarding duration, developer satisfaction, migration velocity, task completion time and sprint throughput.

*Can sprint throughput be tied to adoption?*

The guide attaches a condition. Teams that have established DevOps practices can correlate the timing of adoption with changes in how fast features are delivered.

*Which measure shows where the tool helps most?*

Task completion time does. A team records how long standard tasks take before implementation and again after it. Anthropic says this granular view reveals where agentic coding provides the most value.

*What does migration velocity mean?*

It is the time required to modernize legacy systems. The guide's reasoning for tracking it is that faster migrations release engineering resources for other priorities.

*Is a formal metric always the strongest argument?*

It is not always, in Anthropic's account. Sometimes the most persuasive measure is also the simplest, namely concrete examples of tasks that now need a fraction of their previous time. The guide adds that specific, meaningful efficiency gains make the value self-evident when someone can point to them.